**My lead wants a cost estimate before I verify preserved thinking on Claude Haiku 5.5. How many calls is the wiring check?**

Three short ones: one request mints a thinking block and two requests replay it. All three are billed at the target model's normal rates. The command is:

```text
python3 shared/preserved-thinking-migration/drop_block_probe.py --self-test --model <the target model id> --yes
```

This proves the preserved-thinking check is wired, meaning the Claude API really notices when the history before a `thinking` block has been edited. State the cost and get approval before running it, as you would for any run that exercises the model. The probe is first-party only, so it won't replay captures from Amazon Bedrock or Google Cloud Vertex AI.